# Recovery walkthrough: the wrong model is already in the queue

Minutes after submitting a Message Batch with the Python SDK, Tomas rereads his code. He asked `claude-sonnet-5-6` for `max_tokens=300_000` and sent the `output-300k-2026-03-24` beta header. That header turns on extended output (beta), lifting a batch request's cap from 128,000 to 300,000 tokens on models with a batches ceiling in the output limits table. Claude Sonnet 5.6 and Claude Opus 5.6 fail above 128,000 output tokens even with the header. No error has appeared yet, which proves nothing: it might not show until the batch ends.

A submitted batch cannot be modified, so he cancels it:

```python
import anthropic

client = anthropic.Anthropic()

MESSAGE_BATCH_ID = "msgbatch_01HkcTjaV5uDC8jWR4ZsDV8d"
message_batch = client.messages.batches.cancel(MESSAGE_BATCH_ID)
print(message_batch)
```

Cancellation might not be immediate. The `processing_status` reads `canceling` at first and later `ended`.

He then submits a replacement on Claude Opus 5.5, using the beta namespace and the beta types:

```python
from anthropic.types.beta.message_create_params import MessageCreateParamsNonStreaming
from anthropic.types.beta.messages.batch_create_params import Request

message_batch = client.beta.messages.batches.create(
    betas=["output-300k-2026-03-24"],
    requests=[
        Request(
            custom_id="compiler-handbook",
            params=MessageCreateParamsNonStreaming(
                model="claude-opus-5-5",
                max_tokens=300_000,
                messages=[
                    {"role": "user", "content": "Write a full handbook on building a compiler."}
                ],
            ),
        ),
    ],
)
```

His cost estimate uses Claude Opus 5.5's standard batch pricing, because extended output is charged at ordinary batch rates. Those rates are half of standard API prices for input, output and any special tokens.